**Q: At startup my service should discover token limits and features for whichever Claude model is configured. Possible?**

Yes, through the Models API. Its List Models endpoint, which appears in the API reference as the `models/list` method, describes every available model. For each one, the response carries three things relevant here: `max_input_tokens` and `max_tokens` for token limits, and a `capabilities` object for features. Inside `capabilities` you'll find entries such as `thinking.types.disabled`, `server_tools` and `async_tools`, each reporting support for that model. Your service can call the endpoint on boot, find the configured model in the list, and size its requests from those values. The API reference covers the endpoint's parameters and the full response.